**`claude-haiku-4-5-20251001` and `claude-opus-4-5-20251101`**

`claude-haiku-4-5-20251001` identifies Claude Haiku 4.5, and `claude-opus-4-5-20251101` identifies Claude Opus 4.5. They are the two dated model IDs offered on Claude Models on Google Cloud (Anthropic managed). Claude Opus 4.5 is deprecated. Since this offering follows the Claude API's lifecycle schedule, the deprecation dates published for the Claude API are the ones that apply when you call these models through a Google Cloud project.